Fifteen independent tasks do not call for fifteen workers: 3 is a good starting point. The aim is to get work running in parallel while keeping coordination manageable, and for most workflows that balance sits between three and five Claude Code instances working under a lead session. This is the recommended initial size for agent teams in Claude Code, where those instances are called teammates. The feature is experimental and has to be turned on by setting `CLAUDE_CODE_EXPERIMENTAL_AGENT_TEAMS=1` in `settings.json` or the environment.